End-of-life runtimes, unpatched security issues and dependencies a team can no longer upgrade are signs that a version has fallen behind. If the stack itself is fine, the fitting project is a version bump on the same stack, for example moving from C++11 to C++20, with a runtime version and package set as the end state to aim for. Anthropic's code modernization guide of September 23, 2026, sorts projects by desired end state into three types. It calls this one an uplift, alongside transform and reimagine.